**Steps to get into the Claude Console with Claude Platform on AWS? Which permission?**

The permission is `aws-external-anthropic:AssumeConsole`. Claude Console access on Claude Platform on AWS is federated through AWS IAM, so you start on the AWS side:

1. Assume an IAM role that has `aws-external-anthropic:AssumeConsole`.
2. In the AWS Console, open the Claude Platform on AWS page.
3. Pick a Claude Console role, **Admin** or **Developer**, then click **Sign in**.

The AWS Console then issues a JWT (JSON Web Token) and redirects you to `platform.claude.com`. If this is your first sign-in, the platform provisions your Claude Console user just-in-time, meaning the user is created during that sign-in.